**One codebase, three runtimes: is there a single proxy setting for the Claude client?**

*My library wraps `@anthropic-ai/sdk`, and its users run Node.js, Bun or Deno. I assumed `fetchOptions: { proxy: url }` would cover all of them.*

That key is the Bun form. The Anthropic TypeScript SDK always takes proxy settings through the `fetchOptions` object, but each runtime has its own key and its own kind of value:

| Runtime | Key in `fetchOptions` | Value |
|---|---|---|
| Node.js | `dispatcher` | a `ProxyAgent` from `undici` 7 |
| Bun | `proxy` | the proxy URL as a string |
| Deno | `client` | the result of `Deno.createHttpClient` |

Your wrapper therefore needs a branch per runtime. For the Node.js branch, stay on `undici` 7, because version 8's `ProxyAgent` doesn't work with the built-in `fetch` on Node.js 22 and 24.